**Support preference cookies from Intercom on claude.ai**

Support preferences on .anthropic.com and .claude.ai are the purpose of two 1-week cookies from the third party Intercom, named `intercom-id-#######` and `intercom-session-#######`. A longer-lived Intercom cookie on the same domains handles functionality and security for 9 months, under the name `intercom-device-id-#######`. Each of them falls within Anthropic's Necessary category, so a visitor has no option to refuse it.